**One check for every way of changing a file**

Hiroshi, a researcher whose agent edits both scripts and notebooks, built it on the Python Claude Agent SDK. He registered the same safety function three times, once for creating files, once for editing them and once for changing notebooks, and keeps forgetting to update all three entries.

A multi-tool matcher removes the repetition. In the SDK, a hook is a callback run on an agent event, and a matcher is the pattern tested against the tool name. Multi-tool matchers share one callback across related tools. A pipe-separated exact list such as `Write|Edit|NotebookEdit` triggers the hook for the Write, Edit and NotebookEdit file modification tools:

```python
options = ClaudeAgentOptions(
    hooks={
        "PreToolUse": [
            HookMatcher(matcher="Write|Edit|NotebookEdit", hooks=[file_security_hook]),
        ]
    }
)
```

`PreToolUse` fires before the tool call, and `file_security_hook` stands for Hiroshi's own callback. In TypeScript the entry is `{ matcher: "Write|Edit|NotebookEdit", hooks: [fileSecurityHook] }`.